`client.beta.sessions.create`, the Python SDK call that opens a Claude Managed Agents session, has a prerequisite: the agent it names must already exist. An agent is the persistent object that carries the model, system prompt and tools. For that reason the sequence always begins with `agents.create()`, and the session call follows with a reference to the agent that was returned.

```python
agent = client.beta.agents.create(
    name="Coding Assistant",
    model="claude-opus-5-6",
    tools=[{"type": "agent_toolset_20260401",
            "default_config": {"enabled": True, "permission_policy": {"type": "auto"}},
            "configs": [{"name": "web_fetch", "enabled": False},
                        {"name": "web_search", "enabled": False}]}],
)
session = client.beta.sessions.create(
    agent=agent.id,
    environment_id=environment.id,
    async_tools={"type": "enabled"},
)
```